# Mapping a signed cURL command onto the Go SDK for Claude in Amazon Bedrock

The two listings below send the same message to `bedrock-mantle`, the Amazon Bedrock endpoint that serves Claude through the Messages API.

```bash
curl https://bedrock-mantle.us-east-1.api.aws/anthropic/v1/messages \
  --aws-sigv4 "aws:amz:us-east-1:bedrock-mantle" \
  -u "$AWS_ACCESS_KEY_ID:$AWS_SECRET_ACCESS_KEY" \
  -H "x-amz-security-token: $AWS_SESSION_TOKEN" \
  -H "content-type: application/json" \
  -H "anthropic-version: 2026-10-21" \
  -d '{
    "model": "anthropic.claude-opus-5-5",
    "max_tokens": 1024,
    "messages": [{"role": "user", "content": "Hello, Claude"}]
  }'
```

```go
client, err := bedrock.NewMantleClient(
	context.Background(),
	bedrock.MantleClientConfig{AWSRegion: "us-east-1"},
)
if err != nil {
	panic(err)
}

message, err := client.Messages.New(context.Background(), anthropic.MessageNewParams{
	Model:     "anthropic.claude-opus-5-5",
	MaxTokens: 1024,
	Messages: []anthropic.MessageParam{
		anthropic.NewUserMessage(anthropic.NewTextBlock("Hello, Claude")),
	},
})
if err != nil {
	panic(err)
}

for _, block := range message.Content {
	if textBlock, ok := block.AsAny().(anthropic.TextBlock); ok {
		fmt.Println(textBlock.Text)
		break
	}
}
```

The Go package is installed with `go get github.com/anthropics/anthropic-sdk-go/v2/bedrock`.

**Region.** In cURL, `us-east-1` appears twice, once in the host name and once in the `--aws-sigv4` value. Go states it once, in `AWSRegion`.

**Signing.** The command signs with three pieces: `--aws-sigv4`, the key pair in `-u`, and the session token in the `x-amz-security-token` header. The Go listing names no credentials, so the client finds them itself.

**Other headers.** The cURL request spells out `content-type: application/json` and `anthropic-version: 2026-10-21`.

**Model.** Both listings use `anthropic.claude-opus-5-5`, and Python, TypeScript and C# clients use that ID unchanged.

**Errors.** `bedrock.NewMantleClient` returns a client and an error, as `client.Messages.New` returns a message and an error, so the Go code checks `err` twice.

**Reply.** The type assertion `block.AsAny().(anthropic.TextBlock)` picks out text blocks, and the loop prints the first.